**What `Cloud sessions use your claude.ai login.` means**

`Cloud sessions use your claude.ai login.` is a sentence found in some Claude Code error messages about cloud sessions. It states which identity those sessions run on: your claude.ai login. A different credential that the local session happens to be using, such as an `ANTHROPIC_API_KEY` environment variable, is not what a cloud session runs on.